**How to change an existing `anthropic_beta_deployment`**

Some edits to a deployment managed by the Anthropic Terraform provider behave differently from an ordinary argument change. A deployment here is an agent configured to run autonomously.

1. **Send a new write-only value.** Write-only arguments never reach Terraform state and never appear in plan output, and setting one needs Terraform 1.11 or later. Terraform has no way to see that such a value changed. Edit the value and also change the argument's `_wo_version` companion so that the new value is sent.

2. **Edit beta headers.** The `betas` list holds values for the `anthropic-beta` header. They are sent in addition to `managed-agents-2026-04-01`, which always goes out, and the `betas` set on the provider. A change to this list alone updates the resource in place. When the API no longer accepts one of the values, fix the list and run:

   ```
   terraform apply -refresh=false
   ```

3. **Turn async tools on or off.** The `async_tools` setting lets the agent continue working and reply to messages during tool calls, in each session the deployment creates. New deployments default to `disabled`. Before setting `enabled`, confirm that every model the agent can use supports async tools, since otherwise the request gets a 400. Removing the attribute preserves the current value, so turning the feature off means setting `disabled`.

4. **Read the deployment's state.** The read-only `status` is `active` or `paused`. A value in `paused_reason` is present exactly when the status is `paused`. An archived deployment still reports `active`, so check `archived_at` to tell the two apart. The attributes `id`, `created_at` and `updated_at` are also read-only.